**Will closing this window end the work?**

Kwame, a mobile developer, has two terminal windows open at the end of a meeting. In one he typed `claude` and started a refactor. In the other he ran `claude agents`, dispatched a task and entered its full conversation. He wants to close both windows.

The two sessions behave differently. Claude Code treats every session listed in agent view, the research-preview screen that `claude agents` opens, as a background session, whether or not he is currently attached to it. The second session therefore keeps running without a terminal.

The first session, started by running `claude` directly, is tied to its terminal and ends when that terminal closes, unless he sends it to the background. Before closing that window, Kwame backgrounds the refactor with `/background`, which makes it a background session too.